**For a skill that queries BigQuery, I'd document the table schemas in a reference file rather than have them worked out on every request. Does that line up with the skill-creator guidance?**

It does, and BigQuery is the example the skill-creator guide uses. The guide, a reference file in the plugin-dev plugin of anthropics/claude-plugins-official, describes a `big-query` skill for queries like "How many users have logged in today?" Its analysis is that querying BigQuery requires re-discovering the table schemas and relationships each time. A `references/schema.md` file documenting the table schemas would therefore be helpful to store in the skill. The `references/` directory holds documentation meant to be loaded into context as needed.